**Q: DCF exhibits in the initiating-coverage report: which ones?**

Task 5 (Report Assembly) of the initiating-coverage skill, in Anthropic's financial-services repository, lists two charts and two tables for the DCF (discounted cash flow) Analysis section.

The charts are the sensitivity heatmap, `task4_charts/chart_28_dcf_sensitivity_heatmap.png`, which is marked mandatory, and the waterfall, `task4_charts/chart_29_dcf_waterfall.png`.

One table is DCF Key Assumptions. Claude reads it from the financial model's DCF tab, columns A-C and the first 20 rows, giving Assumption, Value and Source. The other is the DCF Sensitivity Matrix from the Sensitivity Analysis tab. It places WACC (weighted average cost of capital) values in rows and terminal growth rates in columns, and shows the valuation at each combination.